**Questions from a platform team evaluating Claude Haiku 5.5**

*Where can we run it?*
Seven platforms offer Claude Haiku 5.5. Most share one model ID, while the two Amazon Bedrock options use prefixed forms.

| Platform | Model ID |
| :---- | :---- |
| Claude API | `claude-haiku-5-5` |
| Amazon Bedrock | `anthropic.claude-haiku-5-5` |
| Amazon Bedrock (bedrock-runtime) | `global.anthropic.claude-haiku-5-5` |
| Claude Models on Google Cloud (Google managed) | `claude-haiku-5-5` |
| Microsoft Foundry | `claude-haiku-5-5` |
| Claude Platform on AWS | `claude-haiku-5-5` |
| Claude Models on Google Cloud (Anthropic managed) | `claude-haiku-5-5` |

*Is it a current model?*
Yes. Anthropic released it on October 7, 2026, and its lifecycle status reads Active (latest).

*How long can we count on it?*
Retirement is committed to happen not sooner than October 7, 2027. That date is the earliest possible one, not a scheduled shutdown. Anthropic's model deprecations page tracks lifecycle status and retirement commitments for every Claude model.

*What has Anthropic published about how it was evaluated?*
A system card for Claude Haiku 5.5 describes the safety evaluations and deployment decisions behind the model.

*Can we see the instructions it runs with in Anthropic's own products?*
Anthropic publishes the system prompt that Claude Haiku 5.5 uses on claude.ai and in the Claude apps. The published text describes those surfaces specifically.

*Can our tooling discover its limits without someone editing a config file?*
The Models API returns limits and capabilities programmatically, so an internal model catalog can query it for Claude Haiku 5.5. The published figures to expect are a context window of 1M tokens and a synchronous output maximum of 128K tokens.